Two sentences can describe one project risk in completely different words, and a code check has no way of knowing that they mean the same thing. When an eval that tests Claude models includes a field like that, such as a sentence stating a report's top risk, the grading goes to another model that reads the answer and rules on it. That grading model is called an LLM judge. In the exam analogy that Claude Academy uses, the free-text field is the essay question and the judge is the teaching assistant who marks it.